**Q: I'd rather not hand-edit JSON. Is there a way, from inside Claude Code, to stop it summarizing long conversations while I'm away from my desk?**

Yes, in a terminal session. Run `/config` and change the **Idle compaction** row, which turns that behavior off or on. Claude Code saves your choice to your user settings, `~/.claude/settings.json`, and it takes effect right away. The row requires Claude Code v2.1.302 or later. The underlying setting is `idleCompaction`, which defaults to `true`. If you're on a supported version and the row is absent, one possible cause is another settings source, such as a project settings file, setting the key and overriding your user settings.